**Someone said Claude Managed Agents only runs on the newest Opus model. True? And which header do I send?**

That's not correct. Managed Agents supports many models, among them `claude-fable-5-2`, `claude-mythos-5-2`, `claude-opus-5-6`, `claude-sonnet-5-6`, and `claude-haiku-5-5`. Older models are on the list too, including `claude-opus-4-5-20251101`, `claude-sonnet-4-6`, and `claude-haiku-4-5-20251001`.

The beta header value is:

```
managed-agents-2026-04-01
```

You need a beta header because the feature is still in beta. It has that status on both platforms that offer it, which are the Claude API and Claude Platform on AWS.